A user message sent to a Claude Managed Agents session on Amazon Bedrock comes back with more fields than it left with. In the example for the beta Send Events endpoint, the request's event has only `type` and `content`, and the 200 response repeats both inside `data`. Three fields join them: a timestamp such as `2026-03-15T10:00:00Z` in `processed_at`, an object describing the sender in `sent_by`, and an identifier with the `sevt_` prefix, such as `sevt_011CZkZGPp1iBcp4kaQSihUm`, in `id`.